Sometimes the right response to a question about protected health information (PHI) is to give no confirmation for your existing organization, whether the Verification Portal asks or your Anthropic account team is involved. That is the rule for a company holding a Business Associate Agreement (BAA) with Anthropic together with Legacy Zero Data Retention (ZDR). Its route on Claude Models on Google Cloud (Anthropic managed) is a new organization, and it uses the beta Enterprise Frontier Safeguards there.